A developer at a logistics company has built an MCP server, a program that gives Claude tools to call. Her shipment-lookup tool serializes each result to JSON and returns it as a string. She wonders whether that is acceptable, and whether the program on the receiving end could check that the fields arrive with the right types.

The tool-design reference of the `build-mcp-server` skill, part of the `mcp-server-dev` plugin in Anthropic's anthropics/claude-plugins-official repository, answers both questions. Putting `JSON.stringify(result)` in a text block works. The MCP spec also has first-class typed output, built from two parts: `outputSchema`, which declares the shape of the result, and `structuredContent`, which carries the data in that shape. Clients can validate output delivered this way. If she adopts it, the reference says to keep the text version too, since not all hosts read `structuredContent` yet.